The CLAUDE.md file of the GitHub repository anthropics/anthropic-sdk-rust states that the repository has no guides. Instructions for using the Anthropic SDK for Rust are on the SDK's page of the docs site. Anything a caller must know about a particular item belongs in that item's own docs, kept to a line or two. The file also requires that every code block in the docs compiles, and that the wrappers around an example are written as hidden lines.